A failed loop is no reason to skip saving an async tool conversation on the Claude Messages API. When the loop stops, its cleanup writes the unsent final results into the history and gives each stopped background call a `failed` result, without sending any request. Those entries matter only if the history is stored and sent again later. In Anthropic's Python tutorial the cleanup function is `end_running_calls()`, and the step directly after it should be saving `messages`.